**Q: Does the Code with Claude session on teaching agents to learn from your team cover getting the team's judgment back to the agent without manual effort?**

Yes. One topic on the session's claude.com page is closing the feedback loop so that the team's judgment flows back to the agent automatically. Closing the loop here means that the team's judgment returns to the agent, and the page's word for how it returns is "automatically." The same Code with Claude page describes an agent that improves itself daily because its instructions are treated as code, meaning they are edited, reviewed and merged like any pull request (PR).